Eight to twelve pages, 3,000-5,000 words, 8-12 charts and only 1-3 summary tables: these are the dimensions of an equity research earnings update as specified in the GitHub repository anthropics/financial-services. Text is set entirely in Times New Roman, and a user who asks for another font overrides that default. The specification belongs to Anthropic's earnings-analysis skill, which writes reports on quarterly results.